**I assumed it's either the vault credential or the agent identity token, since both want the `Authorization` header. Is there really no way to send both from self-hosted Claude Managed Agents?**

You can send both. The either-or behavior belongs to the `auth` field, which puts the token in `Authorization` instead of a vault credential. Swap `auth` for `agent_token_header` in the MCP server entry:

```yaml
mcp_servers:
  - type: url
    name: tickets
    url: https://mcp-gateway.example.com/tickets
    agent_token_header:
      audience: https://mcp-gateway.example.com
```

The vault credential now occupies `Authorization`, exactly as it would for an entry that has neither field. The agent identity token, the short-lived JWT that names the agent, gets a header of its own called `Agent-Identity-Token`. Its value is the bare token, so the receiver shouldn't expect a `Bearer` prefix there.